**I'm new to this connector and mostly want Claude to look things up in Sentry. I assume it can find more than just issues, like releases and transactions too?**

That assumption is correct. The Sentry connector for Claude has nine tools whose names start with `find_`: `find_organizations`, `find_teams`, `find_projects`, `find_issues`, `find_releases`, `find_tags`, `find_errors`, `find_transactions` and `find_dsns`. Releases and transactions each get their own tool, as do organizations, teams, projects, tags, errors and DSNs. Three more tools sit alongside them on the lookup side: `whoami`, `get_issue_details` and `get_event_attachment`. Together that makes twelve of the connector's 20 listed tools.